**Surely if the `ant apply` step fails in CI, I should skip committing `claude-lock.json`? I don't want to save state from a broken run.**

It's the reverse: commit it anyway. `claude-lock.json` is the lockfile in which the `ant` CLI's `ant apply` records the IDs of the Claude API resources it created. An apply that fails partway still records whatever it created before failing, so that updated file belongs on your default branch at the end of the job.

In GitHub Actions, `if: always()` makes the commit step run regardless of how the apply step ended:

```yaml
- name: Apply
  run: ant apply --yes .
- name: Commit the lockfile
  if: always()
  run: |
    git diff --quiet claude-lock.json && exit 0
    git config user.name "github-actions[bot]"
    git config user.email "github-actions[bot]@users.noreply.github.com"
    git commit -am "Update claude-lock.json [skip ci]"
    git pull --rebase
    git push
```